# The Weather Report Routine in the On-Call Kit

The On-Call Kit, published in the GitHub repository anthropics/oncall-kit, puts Claude in a team's incident channel. It is a reference implementation that is not maintained and does not accept contributions. Its file `templates/routines.md` holds routines, which are standing instructions that a human pastes into the channel. A routine decides when and where work happens, while a skill, a markdown instruction file for one job, decides how it is done.

Routine 6 is the weather report. Its heading marks it as opt-in and tells readers to read the file's cost paragraph first. The paste-ready text is:

```
@Claude every {{10 min}}, run the weather skill from the repo. Its Phase 0
is the cadence guard — target gap {{10 min}} when a page-severity incident
is open, {{60 min}} when quiet — so most firings exit in two reads. Post
to this channel only when one of the skill's gates fires; update the
{{report canvas / repo file}} every full cycle regardless.
```

Values in double braces are placeholders. The opening `{{10 min}}` is the schedule on which Claude is asked to run the repo's weather skill, and a team replaces it with its own interval.

The last sentence of the routine separates two outputs. A message in the channel is conditional: Claude is told to post there only when one of the weather skill's gates fires. The report, kept either as a canvas or as a file in the repository, is to be updated on every full cycle whether or not anything was posted. The cost paragraph describes the same split by saying that the channel only hears about events and the report page absorbs everything else.